From the first plan to the report for the board, a single product carries the whole year-end campaign in Claude Academy's nonprofit marketing example. Planning comes first and drafting the appeal second. Issues are flagged before the appeal goes out, namely tax wording that needs an accountant's confirmation and one impact number with no source Claude can find. A short deck built from the results closes the work. The product used for all of it is Claude Cowork.